Partner authorization and the cancelling of an implementation both appear in the tool names of a payroll server for Claude. An employee partner is named in `authorize_employee_partner`, an integration partner in `authorize_integration_partner`, and an implementation in `cancel_implementation`. All three are shown on the Claude marketplace page for Check, whose server offers over 270 tools for working with the Check Payroll API.